# The `integrate_datasets` pipeline

Anthropic's bio-research plugin contains a skill for scvi-tools, and that skill's reference on single-cell RNA-seq integration gathers the whole batch-correction workflow into one function:

```python
def integrate_datasets(
    adatas,
    batch_key="batch",
    labels_key=None,
    n_top_genes=2000,
    n_latent=30
):
```

The argument `adatas` is a dictionary of {batch_name: AnnData}. Two objects come back: the integrated AnnData and the trained model.

Preparation comes first. The function writes batch labels onto each dataset, joins them with `sc.concat`, and copies the counts into `adata.layers["counts"]`. It then picks highly variable genes in a batch-aware way with `flavor="seurat_v3"` and subsets the data to those genes.

Training takes one of two branches. If `labels_key` is supplied and names a column in `adata.obs`, the unsupervised scVI model trains for up to 200 epochs. The semi-supervised scANVI model is then initialized from it through `SCANVI.from_scvi_model` with `unlabeled_category="Unknown"` and trains for up to 50 epochs, and the embedding key is `X_scANVI`. In any other case scVI alone trains for up to 200 epochs and the key is `X_scVI`. The latent representation is saved in `obsm`, and neighbors, UMAP and Leiden clustering are computed from it.

Inside the function, data is registered with only the counts layer and the batch key. The reference treats further categorical covariates as a separate, advanced setup that adds `categorical_covariate_keys`:

```python
scvi.model.SCVI.setup_anndata(
    adata,
    layer="counts",
    batch_key="batch",
    categorical_covariate_keys=["donor", "technology"]
)
```